A support representative at a software company is watching a caller's long settings page live. The option the caller needs is far down, and the caller keeps stopping short of it. The representative asks her team lead whether she could move the page herself.

The feature for this in the Zoom Cobrowse SDK is Remote Assist. As the `zoom-cobrowse-sdk` skill in Anthropic's knowledge-work-plugins repository describes it, Remote Assist lets the agent, the staff member viewing the session, scroll the customer's page. It comes with a condition: the scrolling happens with the customer's consent. The representative therefore needs the caller's agreement first, and can then scroll down to the right option. Scrolling is the action that the skill names for this feature. Developers who want to add it are pointed to the Remote Assist guide at `examples/remote-assist.md`.